# Pull request: surface step notes in the command-line agent

**Problem.** Our Python agent calls the Claude Messages API with `claude-opus-5-5` and prints only text blocks, so the terminal stays blank while tools run. This model writes progress updates, which are short notes between tool calls. Each one is returned as a separate thinking block just before the tool call that it introduces, and the block is empty unless the request asks for its text.

**Change 1: the request.** The call moves to the beta namespace of the Anthropic Python SDK. The `"updates"` display value is in beta, so the beta name is sent on every request. The `tools` and `messages` variables are unchanged.

```python
response = client.beta.messages.create(
    model="claude-opus-5-5",
    max_tokens=16000,
    thinking={"type": "adaptive", "display": "updates"},
    betas=["thinking-display-updates-2026-08-18"],
    tools=tools,
    messages=messages,
)
```

**Change 2: the output loop.** A `match` on the block type replaces the text-only check.

```python
for block in response.content:
    match block.type:
        case "thinking" if block.thinking:
            print(f"Update: {block.thinking}")
        case "tool_use":
            print(f"Tool call: {block.name}")
        case "text":
            print(block.text)
```

**Why the guard is enough.** With `display` set to `"updates"`, reasoning blocks come back empty and only progress updates have text. The condition `if block.thinking` therefore passes the updates and skips the reasoning blocks. Without it, the terminal would print a bare "Update:" label for each empty block.

**Note for a later port.** If the agent is deployed on Amazon Bedrock (bedrock-runtime), the beta name is sent in the `anthropic_beta` array of the request body.